One-tenth, one-twentieth or one-fortieth of the base input price: which fraction a prompt cache read costs depends on the Claude model. The smallest share, 2.5%, goes to Claude Fable 5.2, Fable 5.1, Mythos 5.2 and Mythos 5.1. The middle share, 5%, covers Claude Opus 5.6, Opus 5.5, Sonnet 5.6 and Sonnet 5.5. The standard share of 10% is what Claude Opus 4.8 pays, which turns its $5 input price into $0.50 per million cached tokens read.